A developer who wants an app to offer sign-in with Claude should create that app in an organization on the first-party Claude API. The reason is that signing in with Claude, a beta feature, isn't supported on Claude Models on Google Cloud (Anthropic managed). Designs for this Google Cloud offering also have to do without two other betas, linked billing and workload authorization grants, and without MCP tunnels.